**Q: I've built plenty of SSE clients. When my Claude Managed Agents stream drops, I just reopen it and the server catches me up on missed events, correct?**

It does not. The server-sent events stream for a Managed Agents session has no replay, so reopening it won't deliver events emitted while you were away. You need to consolidate them yourself, on the first connection as well as on every reconnection:

1. Open the stream with `GET /v1/sessions/{id}/events/stream`.
2. Fetch the event list with `GET /v1/sessions/{id}/events`.
3. Dedupe by event ID, since an event can appear in both.
4. Proceed with normal handling.

Skipping the fetch can leave a pending tool call unanswered, which deadlocks the session.